`baseline-t01-t10` and `v1-t01-t10` are the two rerun variants in the support-desk as-tool example run of Anthropic's single-agent-loop-kit, where variant `v1` calls the `diagnostics` subagent as a tool. The person asked for them at the first check-in on 2026-10-09. They repeat eval tasks t01 and t10, 4 reps of each, and ran from 14:13 to 14:17 UTC with 0 harness errors. The first ran from `main` (0610370) and the second from `as-tool-diagnostics` (52251d4). New names were used so that `baseline` and `v1` stayed as they were.